On a borrowed workstation, Sofia opens Claude Code and finds three things wrong for her: it is signed in as a colleague, the colours are hard to read, and she isn't sure which model is answering. She considers reinstalling.

Built-in commands handle all three from inside the session. `/login` and `/logout` authenticate, switch accounts or sign out, so she can move to her own account and sign out when she hands the machine back. `/config`, also reachable as `/settings`, opens configuration settings such as theme, defaults and editor mode, which deals with the colours. `/model` shows the active model and lets her switch it.

A few Claude Code commands vary by platform and plan; typing `/` on an empty prompt lists what her setup has.